Nikhil writes firmware for a small meeting-room display with no browser, and he needs to know what the very first network call to Zoom should be. In Zoom's Device Authorization Flow, as the Zoom plugin's OAuth guide describes it, the device opens with `POST /oauth/devicecode` and sends its `client_id`:

```javascript
const response = await axios.post(
  'https://zoom.us/oauth/devicecode',
  qs.stringify({
    client_id: process.env.ZOOM_CLIENT_ID
  }),
  {
    headers: {
      'Content-Type': 'application/x-www-form-urlencoded'
    }
  }
);
```

The Zoom OAuth server answers with `device_code`, `user_code`, `verification_uri` and `interval`. Each drives a later step. The display shows `user_code` and `verification_uri` to the person in the room, who authorizes on a phone or computer. The device sends `device_code` when it polls for tokens, and `interval` is the number of seconds between polls.